Raising the reasoning level on a crossword-clue generator seemed to change nothing in its answers, and the developer wonders whether going higher still is worth another paid eval run.

Realized thinking tokens settle the question. They are the thinking tokens a run actually consumed per case, and they show whether Claude's effort setting does anything for the model family under test. The developer compares that figure before and after the step to higher effort. If it moved, the dial is alive and the step can be credited. If it stayed the same, the dial is dead for that family: each further step along that model's row of the model × effort grid is the same cell at a higher price. The row counts as exhausted, and no more runs go to it. Effort curves are per model family, so another family needs its own check.